**Truncated JSON on Claude Fable 5.2: do I need room for double the output?**

*My structured output got chopped off, and I read under "The JSON is cut off" that I should leave room for twice the output. I took that as a rule for every Claude model.*

That note doesn't cover Claude Fable 5.2. In Anthropic's structured outputs troubleshooting guide, three notes under "The JSON is cut off" describe only models later than Claude 5.5: the one on leaving room for twice the output, the one on output that the response doesn't return, and the one on stopping before the limit. Claude Fable 5.2 has a version number below 5.5, so it belongs to the earlier group, along with Claude Mythos Preview.